**How do I know I'm reading the right migration log?**

*First Kubernetes rollback of self-hosted Claude Managed Agents for me. When should I pull the migration log, and what confirms it belongs to this attempt?*

Pull it while the server chart's `helm upgrade` is waiting in a second terminal. In your first terminal, where `$server` holds the server Deployment's name, run:

```bash
kubectl -n cma-server logs job/$server-migrate
```

Look at the number after `binary:`. The right log shows the old release's number there. If it shows the new release's, run the log command again.

Timing matters because a failed migration's log disappears. Missing it means repeating the `helm upgrade` to get another look. If the log contains `cannot downgrade`, wait for Helm to fail and restore a database backup.